**A new Plugin upload is stored but members still get the old version**

When a version uploaded through the Claude Enterprise Plugins API is saved yet members keep receiving the same version as before, a pinned served version explains it. Once a Plugin is pinned, API uploads are kept without being served, although a version from claude.ai might still alter what members get. The pin is set by Update Plugin, `POST /v1/organizations/plugins/{plugin_id}`, and calling that endpoint with the newer version's ID starts serving it.